**Design note: client state for message threads on the Claude Messages API**

A message thread (beta `message-threads-2026-08-12`) keeps a conversation on the server on a best-effort basis. An application that sends the `thread` field itself, without the SDK helper, is the party that resends the conversation when the thread can't go on. It therefore holds the full history and the most recent response `id`. Four variables cover this in Python:

```python
history: list[BetaMessageParam] = []
previous_id: str | None = None
replayed = False
threaded = True
```

`BetaMessageParam` comes from `anthropic.types.beta`.

**`history`** is the application's copy of the whole conversation. It grows only once a request has succeeded: first the new messages, then `{"role": "assistant", "content": reply.content}`.

**`previous_id`** takes the value of `reply.id` at that same moment and becomes `previous_message_id` in the next continue request. It resets to `None` when a reply has `stop_reason == "refusal"`, because a refused thread should not be continued. The refused turn is not added to `history`. The next turn drops or rewords those messages, though a `tool_use` that is still pending needs its `tool_result` regardless.

**`replayed`** is true when the last reply came from a replay, meaning a create request that resent the full conversation in place of a failed continue. Should the very next continue request return `thread_not_found` again, the application abandons threading rather than building a new thread each turn.

**`threaded`** records that decision, and it also turns false after a `thread_unsupported_request` error. From then on each turn is a plain Messages request with `system` and the history plus the new messages. It has no `thread` field and does not send the message threads beta.